When output from the Greenhouse plugin for Claude goes beyond plain prose, it can carry Greenhouse's visual style. A spreadsheet, slide deck, document, chart, markdown table, HTML page or artifact, or a diagram drawn in SVG or Mermaid all fall within that scope. The skill responsible for applying the Greenhouse look to these formats is named brand.